**Making "has text" a reliable test for Claude's notes**

A client on the Claude API may want one simple check: if a `thinking` block is non-empty, show it as a progress update (Claude's note before a tool call). That check is sound in two configurations. On Claude Sonnet 5.5, a mode exists that yields no reasoning blocks and asks for no beta, and it is `type: "between_tools"`. On any model that supports progress updates, Claude Fable 5.2 for instance, the route is sending the `thinking-display-updates-2026-08-18` beta along with `display: "updates"`.